Anthropic's Privacy Policy describes how Anthropic collects, uses, and shares personal information when it acts as a data controller in providing Claude services to an organization. For Claude for Work (Team or Enterprise plans), there is an exception to keep in mind: where Anthropic acts as the data processor, neither the Privacy Policy nor the Anthropic Consumer Terms of Service applies to use of the plan.